**Same term, opposite directions of travel**

"Checking the config next" travels from Claude to the application. "Build at step 4 of 9" travels from the application to Claude, as a result for a slow tool call:

```json
{ "type": "tool_result", "tool_use_id": "toolu_05", "status": "running", "content": "Build at step 4 of 9" }
```

Claude Platform calls both progress updates. When sent as a later result for a running call, the second is an async tools progress update on the Messages API. The first is what the thinking and model migration guidance means by "Progress updates between tool calls".